A car-rental support tool posts a summary of each flagged exchange to the review team's channel: model name, customer prompt, reply. The formatter crashed this morning on a record that had a prompt and no reply.

These records are `compliance_review_item` objects from the Safety Cases API, the beta Compliance API feature for reading messages listed in a Safety Case that Anthropic sends. Their `details` object has five fields: `type`, `message_id`, `model`, `content`, and `content_unavailable_reason`. Inside `content` sit the stored `request` and `response`, and `response` is `null` if no response was stored:

```json
"details": {
  "type": "message",
  "message_id": "msg_01XFDUDYJgAACzvnptvVoYEL",
  "model": "claude-opus-5-6",
  "content": {
    "type": "create_message",
    "request": {
      "model": "claude-opus-5-6",
      "max_tokens": 1024,
      "messages": [{ "role": "user", "content": "Hello, Claude" }]
    },
    "response": null
  },
  "content_unavailable_reason": null
}
```

The formatter needs a null check on `response`. The content also isn't an exact copy of the original exchange.